**Getting feedback after every round of debate practice**

A person who wants their debate responses assessed round by round should say so when asking Claude to build the practice tool. The same message should name the topic and list the arguments the person has already come across, and it should ask explicitly for something interactive. Those elements together make up the request for a debate practice simulator, which Claude builds as an artifact.